A new target model calls for a fresh look at `output_config.effort`, because the suitable starting point is tied to the model. A team moving its Claude API code to Claude Opus 5 is pointed to `high`, the default on Claude Opus 5, as the place to begin. The `claude-api` Agent Skill calls this step effort calibration and carries it out during `/claude-api migrate`.